A marketing consultant has just taken on a client whose ClickFunnels account he has never seen. He wonders how an AI assistant could work with forms or courses there without first being told what each area offers.

The ClickFunnels connector for Claude uses a discovery-based design. Claude first explores what is available in a category and only then reads, creates or updates records on the user's behalf. If the consultant asks about the client's forms, Claude begins by exploring what is available for forms and then acts on the records. The connector's tools include `describe_category`, along with `list`, `fetch`, `create` and `update`.